`Dana@example.com` on one record and `dana@example.com ` with a trailing space on another won't be recognized as the same address unless your code handles case and whitespace consistently before hashing. Switching functions between customers breaks matching too. This matters because Anthropic compares the hashes you supply to find Claude API user profiles of yours that share an email address or a name. You compute them yourself, with a function you pick, and send them as `email_hash` and `name_hash`.